**Q: I assumed that a Linear team has `currentCycle` and `previousCycle` fields, so I wrote a query with both. Did I guess the names correctly?**

Neither field exists. The linear-api skill reference in Anthropic's claude-tag-plugins repository states this explicitly for the Linear GraphQL API. The cycle that is running now comes from `activeCycle` on the team:

```graphql
{ team(id: "ENG") { activeCycle { id number name startsAt endsAt } } }
```

For the team's other cycles, use the second accessor, `team { cycles(filter, first) }`, which takes a filter and a page size and returns cycles under `nodes`. Replace `currentCycle` with `activeCycle`, and look for an earlier cycle in the `cycles` list, since no `previousCycle` shortcut is available.